The work account a user has added to Windows can sign that user in to a managed MCP server in Claude Desktop 20.10192.0 or later, with no click, when the identity provider is Microsoft Entra ID. The administrator turns on **Auto-connect** for a server set to **Bring your own client**, enters the tenant's ID under **Tenant ID**, and changes the default **System browser** choice to the OS identity broker in the **Sign-in flow** field.